A diagnostics lab sketches one Anthropic organization with two workspaces: one drafts patient result letters, and the other runs a safeguarded equipment-ordering agent. The layout doesn't work, because the split has to happen between organizations.

Workloads with protected health information (PHI) belong in a separate organization with HIPAA readiness turned on, and an organization with HIPAA readiness can't get Enterprise Frontier Safeguards (EFS, in beta). The result letters therefore go in the HIPAA-ready organization. The ordering agent goes in another organization that has EFS, and it never receives PHI.

HIPAA readiness requires a Business Associate Agreement (BAA) with Anthropic. That BAA rules out EFS on two other platforms, but on Claude Models on Google Cloud (Anthropic managed) a BAA on its own is no obstacle. If the lab also has Legacy Zero Data Retention, it should use EFS in a new organization.